**Keeping a model from grading its own work**

Say a summarization app generates its text with `claude-haiku-5-5`, and the team likes that same model as a grader because it is cheap and fast. That pairing should be avoided, since the grader would be the exact model whose output is being evaluated. `claude-sonnet-5-6` or `claude-opus-5-6` can fill the role instead. Stated in eval terms, the judge model should differ from the model-under-test, no matter which judge is selected.